The playback controls of a Claude Science animation in Claude let a user watch data change over time. The animation can be played or paused, and its slider can be dragged to a point in time. These controls belong to the interactive viewer, which opens beside the chat on a computer after Claude Science is added. Animations aren't available in the new version of projects (beta), so the chat must be started outside such a project.